`$client->beta->agents->create()` in the Anthropic PHP SDK creates a Claude Managed Agent. It takes named arguments: `name`, `model`, `system` for the system prompt, and `tools` for an array of tool definitions. The object that comes back exposes `id` and `version`.

```php
use Anthropic\Beta\Agents\BetaManagedAgentsAgentToolset20260401Params;
use Anthropic\Beta\Agents\BetaManagedAgentsWebFetchToolConfigParams;
use Anthropic\Beta\Agents\BetaManagedAgentsWebSearchToolConfigParams;

$agent = $client->beta->agents->create(
    name: 'Coding Assistant',
    model: 'claude-opus-5-6',
    system: 'You are a helpful coding assistant.',
    tools: [
        BetaManagedAgentsAgentToolset20260401Params::with(
            configs: [
                BetaManagedAgentsWebFetchToolConfigParams::with(enabled: false),
                BetaManagedAgentsWebSearchToolConfigParams::with(enabled: false),
            ],
        ),
    ],
);
```

This form of `::with()` needs PHP SDK 1.0.0 or later.